**Status Report: What Brex Had Built and What It Was Planning with Claude Code, October 2025**

An Anthropic article dated October 30, 2025, recorded both established practices and future plans for Claude Code, Anthropic's agentic coding solution, at the finance platform Brex.

**In place: context files.** Every major directory in Brex's monorepo had its own `CLAUDE.md` file containing domain-specific context. Brex treated this as structured context management. A new engineer could learn Mastercard integration details or banking regulations without relying on tribal knowledge.

**In place: documentation checks.** The Product AI team had implemented CI/CD checks, run as part of the automated build and delivery process, that verify when code changes might outdate documentation and then prompt updates. Hércules Gimenes, Software Engineering Lead on that team, stressed that up-to-date documentation is something you can trust, calling it "so powerful."

**In development: role-specific agents.** The Data team was developing agents for particular roles, including one to power RevOps tasks.

**In preparation: large-scale analysis.** The same team was getting ready for projects once considered untouchable. Its example was analyzing trillions of credit card transaction itemization data points, which had been too tedious to justify until Claude Code made it feasible.

**Envisioned: self-updating documentation.** The Product AI team pictured more sophisticated context management, in which documentation updates itself automatically and context remains decentralized yet accessible. This went a step beyond the existing checks, which prompted updates when documentation risked going stale.